What a library or service can do decides how to fix an algorithm mismatch on ID tokens from the Sign in with Claude beta. Work through the cases in order and stop at the first match. Tooling that expects RS256 yet handles ES256 should be configured for ES256. Tooling unable to verify ES256 calls for switching the app to RS256 in the Claude Console. Having no library that selects the key means verifying the signature manually.